**Deeply nested bodies and the trust they demand**

Request bodies with many levels or multiline text are best given to `ant`, the Claude API's command-line tool, as one JSON or YAML document on stdin. Nothing is filtered out: a nested field goes into the request whether or not a flag exists for it. The same input carries a risk, since a value like `"@./notes.txt"` makes `ant` open that file and transmit what it holds, and the path may point at anything you have permission to read. If you wouldn't trust the document's origin as much as your own command line, don't use it as a stdin document.